**Covering both token headers takes two runs**

A self-hosted Claude Managed Agents server can deliver an agent token, the signed JWT that names an agent, in either of two headers. An MCP server entry with `auth` sends it in `Authorization`, and an entry with `agent_token_header` sends it in `Agent-Identity-Token`. The gateway test handles a single header at a time, so a gateway that reads both needs two runs. Plain `cma-server check-gateway` covers the first header, and the same command with `-agent-token-header` covers the second.